AI Fluency, as Anthropic's AI Fluency Framework defines it, is the ability to interact with AI systems in ways that are effective, efficient, ethical, and safe. The definition names four qualities, and a fluent interaction has all of them. Claude Academy's course AI Fluency for Creative Work introduces the term in its lesson "The 4D Framework", where the framework then divides this ability into four competencies.